**`BetaBrowserWaitInput` (Claude beta Messages API)**

`BetaBrowserWaitInput` is the input for the browser toolset's `wait` tool in the Claude beta Messages API, and that tool pauses for the given duration. The required `duration` field is a number of seconds, with a minimum of 0 and a maximum of 30. An optional `tab_id` field is also accepted. The example below asks for a five-second pause.

```json
{
  "duration": 5
}
```